Three separate details go into each review that Daniel, an engineering manager, requests from Claude Code: which pull request, how urgent it is, and who follows up. Each detail belongs in a different spot in his saved prompt.

Positional placeholders handle this. In a Claude Code slash command (a Markdown prompt file invoked with `/` and its name), `$1`, `$2`, `$3` and so on each capture one individual argument. The command-development skill of Anthropic's plugin-dev plugin gives this example:

```markdown
---
description: Review PR with priority and assignee
argument-hint: [pr-number] [priority] [assignee]
---

Review pull request #$1 with priority level $2.
After review, assign to $3 for follow-up.
```

Invoked as `/review-pr 123 high alice`, it puts 123 in `$1`, high in `$2` and alice in `$3`. The prompt becomes "Review pull request #123 with priority level high. After review, assign to alice for follow-up."